A program manager suspects hidden obstacles keep her teams from moving faster with AI, but nobody can say what they are. DoorDash co-founder and CTO Andy Fang found that a hard time limit brings them out. He told Boris Cherny, creator of Claude Code at Anthropic, in an Office Hours conversation that he had challenged DoorDash's team to finish projects in 3 to 5x less time using AI, and that setting this kind of constraint is "pretty eye opening" about the challenges people run into. A lot of it, Fang said, concerns two things. One is how people use coding agents. The other is how they use standardized skills, which DoorDash wants so that everyone can get the learnings of the most prolific people.